An MCP server sometimes needs structured input in the middle of a task, and Claude Code 2.1.76 gave servers a way to ask for it with an interactive dialog built on form fields or a browser URL. This capability is called MCP elicitation. For intercepting a response and overriding it before it is sent back, that release added the `Elicitation` and `ElicitationResult` hooks.